**Shipping the master key inside a desktop tool**

A surveying firm's developer is packaging a desktop tool through which field crews ask an agent to tidy measurement files. The simplest route seems to be building the server API key of the firm's self-hosted Claude Managed Agents deployment into the installer.

That key reaches every environment in the deployment and should stay with administrators. To keep callers in one deployment apart, he does this instead:

1. Turn on single sign-on, so that callers present tokens from the firm's identity provider.
2. Map each group, such as field crews or tool developers, to the `user` or `developer` role.
3. Leave the server API key out of the installer.

Roles have limits. They govern only the requests that a caller makes with their own token, and any caller with a role can still run sessions in every environment.